The secrets store for a theater's stage-cue planning agent holds entries named `key1`, `key2` and `key3`. A developer tidying it up wants labels that say what each entry proves and to whom.

The theater runs self-hosted Claude Managed Agents, meaning that the service (API, agent loop and storage) and the sandboxes are on its own infrastructure. That setup has three credentials, each with a separate purpose:

- The **server API key** authenticates requests to your server. Applications, the `ant` CLI and the admin CLI hold it.
- The **inference credential** authenticates the server's model calls to your inference provider, the place where the model runs. The server holds it.
- The **environment key** authenticates one environment's work queue and that environment's sessions. The workers that poll the server hold it.

Tracing which program reads each entry tells the developer which of the three names to give it.